**`S3_INPUT_URI` and `S3_OUTPUT_URI` for scribe batch jobs**

`S3_INPUT_URI` and `S3_OUTPUT_URI` are batch variables of the scribe skill in the Zoom plugin, a partner-built plugin in Anthropic's knowledge-work-plugins GitHub repository. `S3_INPUT_URI` is the input prefix or file URI, and `S3_OUTPUT_URI` is the output transcript destination. The skill's environment-variable reference lists both as "Usually" required for batch, and says the URIs come from the developer's own cloud storage path design.

```bash
export S3_INPUT_URI="your_input_prefix_or_file_uri"
export S3_OUTPUT_URI="your_output_transcript_destination"
```